**Production edge cases of the supersession election**

The supersession election is the pattern in which copies of an MCP App widget in a Claude conversation compare a server-minted key over a `BroadcastChannel`, so that only the newest stays active. Its basic form handles the common case. A production widget accounts for four further matters: the scope of the channel when a fixed `ui.domain` is set, a server key that arrives late, caching of the key across remounts, and the requests that a custom `postMessage` bridge would drop.